**Decision guide: does the Twilio plugin for Claude fit the job?**

The Twilio plugin on the Claude marketplace helps users find the right Twilio API for SMS, voice AI agents, email and OTP (one-time password) verification. The questions below help decide whether it suits a given piece of work.

**1. Is the work happening in Claude or Claude Code?**
Those are the two places where the plugin makes Twilio's docs and API specs available for building SMS, voice, email and AI agent features.

**2. Is the question about one of the tasks the plugin handles?**
Users can ask how to do any of the following:

| Area | What can be asked |
|---|---|
| Messaging | Sending SMS, WhatsApp, RCS or Twilio Email |
| Calling | Making and receiving calls |
| Agents | Building voice AI agents |
| Verification | Verifying users with OTP |
| Registration | Registering for A2P 10DLC and toll-free messaging |

**3. Does it concern another part of Twilio?**
Coverage extends past those five areas. Lookup, phone numbers, Flex, TaskRouter and Studio are included as well.

**4. Is the goal an explanation or an action?**
The plugin only reads documentation. A developer who wants to learn how to send a WhatsApp message, or how toll-free registration works, is asking the kind of question it serves. Sending the message or submitting the registration lies outside a documentation-only plugin.

**5. Is signing in an obstacle?**
It is not, because the Twilio plugin requires no sign-in.